**Return value of `sendCommand`**

`sendCommand`, the command channel's send method in the Zoom Video SDK for Windows, returns a `ZoomVideoSDKErrors` value. The example in the Zoom plugin from Anthropic's knowledge-work-plugins repository compares it with `ZoomVideoSDKErrors_Success` and counts a match as a successful send. For any other value, the example prints the error code and returns false.

```cpp
ZoomVideoSDKErrors err = m_cmdChannel->sendCommand(nullptr, command.c_str());
if (err == ZoomVideoSDKErrors_Success) {
    std::wcout << L"Sent to all: " << command << std::endl;
    return true;
}

std::cout << "Send failed: " << err << std::endl;
return false;
```